**Pulling Claude's plan out of a generated test case**

To read, edit or reuse the plan Claude writes when inventing test values for a prompt template, you need to separate it from the rest of the response. The Claude Cookbook recipe "Generate synthetic test data for your prompt template", published August 16, 2024, does this in Python on output from `claude-sonnet-5-5`. It searches the response string `result` for everything between `<planning>` and `</planning>`, using `re.DOTALL` so the match spans lines. When no plan is stored yet, it puts the tags back around the trimmed text. The match object is named `planning_match`.

```python
planning_match = re.search(r"<planning>(.*?)</planning>", result, re.DOTALL)
if planning_match and not planning_text:
    planning_text = "<planning>\n" + planning_match.group(1).strip() + "\n</planning>"
```